Seeing what is on the workspace list of an organization's OpenTelemetry destination in the Claude API takes one GET request. The newest entry on the list comes at the top. The path is the telemetry destination's own path, including its `destination_id`, followed by `/workspaces`:

```
GET /v1/organizations/telemetry_destinations/{destination_id}/workspaces
```

This endpoint goes by the name List Telemetry Destination Workspaces.